**Q: I run an online shop. I'd love for shoppers to search products through Claude without an account, but order history obviously needs a login. Can one MCP server do both?**

Yes, with lazy authentication. People use the server's safe tools, such as product search, without signing in, and Claude asks them to sign in only when they use a tool that needs it, such as the one that lists orders. In the Claude app, the setting is **Sign in when needed**. Safe tools are those that read only public data, change nothing, and cost little to run. Lazy authentication works only with OAuth, not with an API key. It also takes extra code, so choose it only if some of your users may not have an account yet.